**Driving a browser or a desktop from the Anthropic TypeScript SDK**

To control a real browser through tools, the Anthropic TypeScript SDK provides the browser toolset, and to control a desktop it provides the computer toolset. In each case you write your own class that extends a beta abstract class from the SDK. For a real browser, the class to extend is `BetaAbstractBrowserToolset20260801`. For a desktop, the class to extend is `BetaAbstractComputerToolset20260801`.